**I figured every rate limit entry would list its models, and that the list would be identical across our workspaces. Instead some are `null` and two workspaces disagree. Why?**

Both results are expected from the Claude API's beta List Workspace Rate Limits endpoint (`GET /v1/organizations/workspaces/{workspace_id}/rate_limits`). An entry's `models` field holds the model names that its limits apply to, aliases included, but only when `group.type` is `"model_group"`. For any other group type, such as batch or files, `models` is `null`.

The mismatch between workspaces comes from how the list is scoped. It covers the models that the particular workspace has access to, so two workspaces can return different lists.